**Giving a conclusion on one flagged message**

To judge a single message within a review case, a caller of the Claude platform's beta Compliance API points at the message and states a conclusion. Each flagged message is a `BetaComplianceReviewTranscript` among the case's `transcripts`, and its `item_id` string identifies it. The conclusion goes in `determination`, as `"violation"` or `"no_violation"`. The object that joins the two is `BetaComplianceReviewVerdictParam`, shown here with a placeholder ID:

```json
{"determination": "violation", "item_id": "<item_id of a transcript>"}
```